**What is ICE Data Services in the Claude marketplace? I saw the name and can't tell what it's for.**

ICE Data Services is a plugin listed in the Claude marketplace, and its stated purpose is to "Analyze U.S. fixed income trade and reference data." In practice that means two kinds of bond information. The first is trade data, both real-time and historical, for corporate, agency and securitized products reported to FINRA TRACE and for municipal bonds reported to MSRB RTRS. The second is reference data, which describes the bond itself, including its coupon details and maturity date. The listing carries an "Add to Claude" link, and the plugin comes with six tools.